A GitHub workflow that needs to reach Claude has four authentication methods to choose from: the direct Anthropic API, Amazon Bedrock with OIDC authentication, Google Vertex AI with OIDC authentication, or Microsoft Foundry with OIDC authentication. OIDC stands for OpenID Connect. Of the four, the direct Anthropic API is the default. These are the options supported by Claude Code Action, the GitHub action that answers questions and implements code changes on pull requests and issues, published as `anthropics/claude-code-action`.